Claude Sonnet 3.5 received an upgrade that became available on the Claude API on October 22, 2024. The same release added computer use tools, which are defined by Anthropic, for use with that new version of the model. Claude Haiku 3.5 followed on November 4, 2024, arriving on the Claude API as a text-only model. Vision support was added to Claude Haiku 3.5 later, on February 24, 2025.